To place a product in a creator's hand without altering her photo or the product, a `nano-banana-2` prompt can do three jobs in order. First it states the edit and the grip, with `@Image1` as the avatar and `@Image2` and `@Image3` as product shots. Next it locks face, hair, outfit, jewelry, room and lighting. Last it demands a pixel-faithful copy of the product and says "do not invent details." The QuickDesign skill in anthropics/claude-plugins-community shows this pattern with a sneaker:

```
Edit @Image1: add a beige low-top sneaker matching @Image2 / @Image3 exactly
in her right hand, held at chest level with the side profile facing the lens.
Keep her face, hair, outfit, jewelry, the room, and the lighting unchanged
from @Image1. Replicate the sneaker's stitching pattern, suede toe, and
gum sole pixel-faithfully from @Image2 and @Image3 — do not invent details.
```